**Q: Spawning four agents to describe sorting algorithms seems like overkill. Is that really the use case the Claude Cookbook latency notebook recommends?**

No, it's a wiring check, not an example task. The end-to-end test in the Python notebook "Multi-agent teams under latency pressure and budgets" (September 18, 2026) is one short run to confirm that everything is connected before you add your own tools. There is no built-in task: you bring the tools, prompts and question.

With `TASK_TOOLS` (the list of task tools) empty, the team works from the model's own knowledge; the default model is `claude-fable-5-1`. The test question therefore tells the lead explicitly to spawn one helper each for quicksort, mergesort, heapsort and timsort, so that the run gives you something to inspect.